**What if my tool takes ages to answer?**

*Some of my queries are slow. Does Claude's paused code wait forever?*

It waits about 4 minutes. In programmatic tool calling on the Claude API, Claude's code in the code execution container (version `code_execution_20260120` or later) pauses for your tool result. If none arrives in that window, the pending call raises a `TimeoutError` inside the code. The error reaches Claude through `stderr`, and a retry of the call typically follows:

```json
{
  "type": "code_execution_result",
  "stdout": "",
  "stderr": "TimeoutError: Calling tool ['query_database'] timed out (no response after 270s).",
  "return_code": 0,
  "content": []
}
```

This object is the `content` of a `code_execution_tool_result` block. Note that `return_code` is 0 in this example, so read `stderr` to spot the timeout.